**Q: I've always just edited the top-level `output_config.effort` between requests in the same conversation. Why bother with a system message instead?**

The prompt cache is the main reason. Changing the top-level effort value between requests can invalidate all or part of the cache. Per-message effort avoids that, and it is the preferred approach. You add an empty `role: "system"` message with the new level in `output_config.effort`, everything before it stays unchanged, and the cached prefix keeps matching.

Per-message effort is in beta on select Claude models, such as Claude Opus 5.6 and Claude Sonnet 5.6, and requires the `mid-conversation-output-config-2026-07-01` beta header. When you use it, hold the top-level value constant.